A parent organization's roles do not carry down to an organization's Security posture page in claude.ai. Whether access comes from **Owner**, **Primary owner**, or a custom role with **Owner access**, **Can manage**, or **Can view**, the member must hold that role in the organization itself. A member with no qualifying role in the organization cannot see the page, which is headed **Security Center**.